Mei, a customer success manager, received two research briefs about her client's integration questions. One was marked High and the other Medium, and she wants to know what separates them.

The labels come from the `/customer-research` skill in Anthropic's customer-support plugin. High Confidence means the answer is confirmed by official documentation or an authoritative source, multiple sources corroborate it, and the information is current, verified within a reasonable timeframe. The model phrasing is "I'm confident this is accurate based on [source]."

Medium Confidence covers an answer found in informal sources such as chat or email but not in official docs, a single source without corroboration, or information that may be slightly outdated but is likely still valid. It comes with advice to check: "Based on [source], this appears to be the case, but I'd recommend confirming with [team/person]." Mei should get the second answer confirmed.